The List Workspace Members response in the Claude API's beta organization endpoints is a JSON object with four top-level fields. `data` is an array of `BetaWorkspaceMember` objects, and `first_id`, `has_more` and `last_id` carry the pagination information.

```json
{
  "data": [
    {
      "type": "workspace_member",
      "user_id": "user_01WxYzAbCdEfGhJkMnPqRsTu",
      "workspace_id": "wrkspc_01AbCdEfGhJkLmNpQrStUvWx",
      "workspace_role": "workspace_admin"
    }
  ],
  "first_id": "first_id",
  "has_more": true,
  "last_id": "last_id"
}
```